**Q: I keep seeing "Company 101" in the initiating-coverage skill. What goes in there, and how much detail do the executives and rivals get?**

"Company 101" is the company background part of the report in Task 5 (Report Assembly) of the initiating-coverage skill, from the equity-research plugin in anthropics/financial-services. It has eight sections: Company Description, Company History, Management Team, Products & Services, Customers & Go-to-Market, Industry Overview, Competitive Landscape and TAM Analysis (TAM stands for total addressable market).

Management Team gives a 300-400 word bio for each of 3-4 key executives, including role, background, accomplishments and education, and it also covers governance structure. Competitive Landscape covers 5-10 key competitors, along with market positioning, competitive advantages and market share analysis.